**I'm meeting our support team before we automate routing with Claude. What should I ask them?**

Focus on how they route tickets today, because understanding the existing ticketing system is crucial before you automate it. Useful questions include:

- Which criteria decide the SLA (service level agreement) or service offering that applies?
- Does routing determine the support tier or the product specialist who receives a ticket?
- What automated rules or workflows already exist, and in which cases do they fail?
- How are edge cases and ambiguous tickets handled?
- How does the team prioritize tickets?

The answers feed directly into your build. The more you know about how humans handle particular cases, the better you can work with Claude on the routing task.